A site reliability engineer runs Claude Code in auto mode inside a cluster pod with an egress allow-list. The job stalls because the classifier, which reviews tool calls in place of permission prompts, blocks Claude's request for the host's own credentials.

The Host containment entry of `autoMode.environment` addresses this, and it requires Claude Code v2.1.257 or later. Its default assumes an ordinary developer machine or CI runner with open internet. For a container, VM, or pod with an egress allow-list or neighbors it must not touch, the entry should name the allowed hosts, whether the cloud metadata endpoint should be reachable, and which cloud project, cluster, or registry the task uses and under what identity. Until that identity is named, requests for the host's own credentials stay blocked.

```json
{
  "autoMode": {
    "environment": [
      "$defaults",
      "Host containment: pod with egress only to artifacts.example.com; metadata endpoint should be reachable; uses cluster acme-build as identity build-agent"
    ]
  }
}
```